The wording of `error.message` is suitable for a log line but is never the thing to test when deciding how a Claude API call failed. TypeScript code asks which class the thrown error belongs to:

```typescript
try {
  const response = await client.messages.create({
    model: "claude-opus-5-6",
    max_tokens: 16000,
    messages: [{ role: "user", content: "Hello" }],
  });
} catch (error) {
  if (error instanceof Anthropic.AuthenticationError) {
    console.error("Invalid API key");
  }
}
```

The class in this check is one of the typed exception classes that `@anthropic-ai/sdk` makes available on its default `Anthropic` import.